A lone API alert about a Claude credential becomes clear evidence of misuse when it is matched with what happened on the same machine. Matching suspicious Claude credential activity to that machine's runtime and security events is what Sysdig does through its Claude Compliance API integration, giving security teams full context for a response. Claude Enterprise organizations need their Primary Owner to enable the Compliance API, under Organization settings > API, and need an access key before connecting Sysdig.